A bakery group runs two separate links from Claude, one to ordering tools and one to staff rosters. The developer wants the roster machine to double as a second home for the ordering link, and she is about to paste in the usual folder commands.

For a Docker Compose host added to a Claude Enterprise MCP (Model Context Protocol) tunnel, these commands create the deployment directory and its `data` directory:

```bash
mkdir -p mcp-tunnel/config && cd mcp-tunnel
sudo install -d -m 0700 -o 65532 -g 65532 data
```

She should check the roster machine first. If it already runs a tunnel stack from a directory named `mcp-tunnel`, the same name replaces that stack's containers and can overwrite its files. In that case she picks another install name and uses it in place of `mcp-tunnel`. The directory also needs a `.env` file with values from the ordering tunnel's first host.